# Helping Anthropic support find your organization's crash reports

An administrator who reports a problem with Claude Desktop on third-party (3P) needs Anthropic support to be able to find that issue. An organization ID makes this possible: the app attaches one to its essential telemetry, the category that covers crashes, error stack traces, and performance timings. The setting that administrators configure for this purpose is `deploymentOrganizationUuid`.